The Mitratech Legal plugin for Claude relies on each user's own login to Mitratech TeamConnect. A user signs in with their own TeamConnect account. As a result, according to the plugin's Claude marketplace listing, Claude sees and changes only what that user's TeamConnect permissions allow.